Checkpoints are the signed statements at the center of the Access Transparency transparency log, a beta Merkle-tree log that organizations read through Anthropic's Compliance API. A checkpoint is a short text document with three pieces of information: the log's origin (its fixed identifier), its current size, and the root hash that commits to every leaf, or logged event. Anthropic publishes one whenever the log grows. One or more of the log's signing keys sign each checkpoint.